Picking the typed messages out of an array is done with `grep` once Ruby code runs on Claude API SDK v2 (API version `2026-10-21`):

```ruby
typed = messages.grep(Anthropic::MessageParam)
```

Branching with `when Anthropic::MessageParam` continues to match too. The check that stops working is `messages.select { _1.is_a?(Anthropic::MessageParam) }`, whose test is now `false` for every message. The reason is that `UserMessageParam`, `AssistantMessageParam`, and `SystemMessageParam` are separate classes joined in the union `Anthropic::MessageParam`.